An edtech company runs a server that scores text against its own rules, and a developer wants it to stop certain staff prompts before Claude processes them. His prototype polls activity records, so it only notices a prompt once the answer already exists.

Inference hooks are the feature for blocking. They act inline: the organization's AI security server receives each governed prompt before inference, meaning before the model runs on it, and can deny that prompt in real time.

The Claude Compliance API, which his prototype polls, retrieves records after the fact, so its timing doesn't match this goal. Its strength is depth: it returns richer data, such as organization settings and full non-text files. He should use inference hooks for the real-time denial, and turn to the Compliance API when a later review needs those fuller records.